**Q: Is there a single recommended way to authenticate to the Claude API, so I can standardize on it everywhere?**

No single method is recommended for every environment; the answer turns on where the code executes.

- **Local development:** signing in with Anthropic's `ant` CLI is the recommended option. Run `ant auth login` and complete the sign-in in your browser.
- **CI:** set up Workload Identity Federation instead.
- **A server with an identity provider:** this also calls for Workload Identity Federation instead of CLI sign-in.

A project that is written on laptops, tested in CI and deployed to such a server would therefore use CLI sign-in on the laptops and Workload Identity Federation for the other two. Other authentication methods exist too, including an API key supplied through `ANTHROPIC_API_KEY`.